**Clicking through to a gitlab.com issue**

Sofia is a freelance web developer whose client hosts a shop on gitlab.com. She keeps a note with the project's issue URL prefix and pastes numbers onto it whenever Claude names an issue in Claude Code.

The note is unnecessary for two-part references. When the repository that Claude Code identifies from the git remote is on gitlab.com, an issue reference link for `owner/repo#123` goes to:

```
https://gitlab.com/owner/repo/-/issues/123
```

This address has `/-/` before `issues`, which the GitHub form lacks. A mention of `bakery/storefront#7` therefore opens `https://gitlab.com/bakery/storefront/-/issues/7` when Sofia clicks it in a terminal that supports hyperlinks. Two shapes won't link: a nested path like `group/subgroup/project#123` and a bare `#7`.